Anthropic's dcf-model skill, part of the financial-services repository on GitHub, handles multi-segment companies by recommending a separate discounted cash flow (DCF) model for each business unit. Growth rates and margins differ by segment. The segment values then feed a sum-of-parts valuation, which adds the parts together to value the whole company, and the skill says to consider synergies as well.